**Validate tool calls** is an Inference hooks option (Claude Enterprise only) under which a response that produces a tool call frame pauses for the verdict from your AI security server, the HTTPS service that answers allow or deny. That wait happens in shadow mode just as it does under enforcement. File checks behave alike: while they are on, every checked upload waits for its own verdict, and shadow mode does not remove that wait either.